# Choosing an Authentication Method for Claude Code on Microsoft Foundry

Claude Code can authenticate to Microsoft Foundry in three ways: with an API key, with Microsoft Entra ID, or with a bearer token. Pick the one that best fits your security requirements.

| Method | What you set | Where the credential comes from |
|---|---|---|
| API key | `ANTHROPIC_FOUNDRY_API_KEY` | The Microsoft Foundry portal |
| Microsoft Entra ID | Neither variable | The Azure SDK default credential chain |
| Bearer token | `ANTHROPIC_FOUNDRY_AUTH_TOKEN` | Another process that obtained an Entra ID access token |

**Is storing a key acceptable?** Then an API key works. The value is listed as **API Key** under **Endpoints and keys** on your resource in the portal. Copy it and export it:

```bash
export ANTHROPIC_FOUNDRY_API_KEY=your-azure-api-key
```

**Would you prefer to have no API key to store?** Use Microsoft Entra ID. With `ANTHROPIC_FOUNDRY_API_KEY` and `ANTHROPIC_FOUNDRY_AUTH_TOKEN` both unset, Claude Code gets tokens from the Azure SDK default credential chain, which offers a variety of methods for authenticating local and remote workloads. On a local machine, sign in through the Azure CLI with `az login`.

**Does another process already hold an access token for you?** A host application or a sign-in script may have obtained one. Pass that token, issued by Microsoft Entra ID for your resource, to Claude Code:

```bash
export ANTHROPIC_FOUNDRY_AUTH_TOKEN=your-entra-access-token
```

Claude Code attaches the value to every request as the `Authorization: Bearer` header.

**What if several are present?** The bearer token wins. `ANTHROPIC_FOUNDRY_AUTH_TOKEN` overrides `ANTHROPIC_FOUNDRY_API_KEY`, and it also overrides the default credential chain.